Lucía maintains internal scripts for a university library. Each one opens a connection to a tool server, and each one ends with tidy-up lines she copied by hand. She keeps forgetting those lines in new scripts and wants to stop having to remember them.

Her connection is a client session from the Model Context Protocol (MCP) Python SDK, and that session requires resource cleanup when the application is done with it. The Claude Academy course on Claude with Google Cloud's Vertex AI handles this by wrapping the session in a custom MCP client class. The class takes care of connection management and cleanup automatically. Lucía can write such a class once and have each script use it. In the course's example the class is named `MCPClient`:

```python
async with MCPClient(
    command="uv", args=["run", "mcp_server.py"]
) as client:
    result = await client.list_tools()
```